To make a deal summary look like a high-end financial brief, the slide stays mostly black, white and gray, and color is never applied for decoration through background fills, accent bars or gradients. It has to signal something or be expected: red can mark a down round (one priced below the prior valuation), green can mark a standout metric, and company logos keep their colors. This minimal, monochrome-first rule belongs to the funding-digest skill in the S&P Global plugin of the anthropics/financial-services repository.